**My EKS pod already has a token at `AWS_WEB_IDENTITY_TOKEN_FILE`, so I pointed the Claude API federation exchange at it. It keeps failing. Shouldn't that token work?**

That token is for AWS API calls. IAM roles for service accounts (IRSA) injects it with the audience `sts.amazonaws.com`, while your Workload Identity Federation rule should match `https://api.anthropic.com`. An `aud` claim that doesn't match the rule is the most common EKS-side reason for a failed exchange.

Don't reuse the IRSA token. Project a second, dedicated one in the Pod spec:

```yaml
volumes:
  - name: anthropic-token
    projected:
      sources:
        - serviceAccountToken:
            audience: https://api.anthropic.com
            expirationSeconds: 600
            path: token
```

Mount the volume at its own path, such as `/var/run/secrets/anthropic.com`, and exchange that file's token.